Mixing writing systems, such as slipping a Cyrillic letter into an otherwise Latin word, prevents a plugin from being submitted to the Claude plugin directory. Look-alike letters and invisible characters have the same blocking result. The developer portal's validation report describes the rule in words, because this check has no finding title. The two fields it covers in `.claude-plugin/plugin.json` are `displayName` and `author.name`.